**Postmortem: the latency-and-tokens alert that never received data**

*Summary.* A platform team at a Claude Console (Claude Platform) organization built an alert to warn them when a release drove token consumption up. The job behind it never returned any usage, because it authenticated with the wrong kind of key.

*What the job did.* It called the usage endpoint of the legacy Usage and Cost API, which suits this purpose: its data can feed alerting, track how a product performs, and show whether a change to the system made things better.

```bash
curl "https://api.anthropic.com/v1/organizations/usage_report/messages?\
starting_at=2025-01-08T00:00:00Z&\
ending_at=2025-01-15T00:00:00Z&\
bucket_width=1d" \
  -H "anthropic-version: 2026-10-21" \
  -H "x-api-key: $ANTHROPIC_ADMIN_KEY"
```

*Cause.* An engineer had filled `ANTHROPIC_ADMIN_KEY` with the workspace key that the product uses. The endpoint above and its companion, `/v1/organizations/cost_report`, both belong to the Admin API and need Admin API credentials. A key limited to one workspace is not accepted by either of them.

*Fix.* The team had three valid choices:

- a Console Admin API key, recognizable by the prefix `sk-ant-admin01-...`
- an access token carrying the `org:admin` scope
- a personal or service account key scoped to the organization, which can do only what its user or service account is permitted to do

They chose the Console Admin API key.

*Follow-up.* The same credential works with the Usage and Cost Analytics API (beta), which is the API recommended for new integrations, so the team opened a task to evaluate it. A suggestion to try the legacy Claude Enterprise Analytics API cost and usage endpoints was closed, since a Claude Console organization can't call them.